A data-journalism tool moves to `web_search_20260209`. The developer has heard that this version runs code to filter results, so they add the older code execution tool definition from a previous project. The Claude API rejects the combination.

The `_20260209` and later versions of web search and web fetch do rely on code execution internally. They use it for dynamic filtering, which applies filters against search results. A `code_execution` tool does not have to be declared for that purpose: when dynamic filtering runs, the API provisions code execution for the request on its own, and both tools share one execution container. The web tool alone is enough:

```json
{
  "type": "web_search_20260209",
  "name": "web_search"
}
```

Should the developer still include a code execution tool, it has to be `code_execution_20260120` or later. Older code execution versions are refused next to these web tool versions.